**Making something run at a fixed point in Claude Code**

When an action should happen at a set moment, say after a file edit, at the start of a session, or ahead of a tool call, its timing should not depend on the model choosing to do it. Claude Code lets you attach your own handler to that lifecycle point, where it fires automatically and deterministically. What runs may be a subagent, an LLM prompt, an MCP (Model Context Protocol) tool, an HTTP endpoint, or a shell command. This mechanism is called a hook.